**Managed Agents prompt versioning and rollback tutorial: prerequisites**

The Claude Cookbook tutorial on Managed Agents prompt versioning and rollback, published April 7, 2026, requires Python 3.11+, `anthropic>=2.0.0` and an Anthropic API key set as `ANTHROPIC_API_KEY`. It also reads a labelled support-ticket fixture that sits in the notebook's directory. The default model is `claude-sonnet-5-5`, which the `COOKBOOK_MODEL` environment variable can override.

```python
%pip install -q "anthropic>=2.0.0" python-dotenv
```

```python
import os
from anthropic import Anthropic

MODEL = os.environ.get("COOKBOOK_MODEL", "claude-sonnet-5-5")
client = Anthropic()
```